**Can I set up span export from the Claude API in code instead of clicking through the Console? I use Python.**

Yes. With admin credentials, the Anthropic Python SDK can create a telemetry destination, which gives the API your observability platform's OTLP endpoint and authentication headers:

```python
import anthropic

client = anthropic.Anthropic()

destination = client.organization.telemetry_destinations.create(
    endpoint_url="https://gateway.example.com/otlp",
    headers={"authorization": "Bearer YOUR_OBSERVABILITY_API_KEY"},
    traces={"content_mode": "metadata_only"},
    workspaces={"type": "all"},
)

print(destination.id)
```

Replace the URL and headers with your platform's values. This example selects the metadata-only content mode and covers all workspaces, and the `id` on the returned object identifies the new destination. The telemetry destinations API has further methods for listing, testing, changing, and deleting destinations, and for adding or removing a single workspace.